Two engineers on a Claude-based bug-fixing bot disagree about a block in the opening prompt that forces a reasoning ritual. One fears quality will drop without it, and the other calls it clutter.

A two-cell ablation settles the matter cheaply. A cell is one configuration run on the eval. Cell one uses the cleaned prompt opener, and cell two uses the same opener plus the suspect block. Comparing cost and quality shows whether the block is load-bearing.

In a measured case involving a forced-reasoning ritual, the two cells came within 2% of each other on cost and tied exactly on the held quality gate, the quality measure the search had to maintain. The ritual was dead weight at the scale that test could detect. The engineers should run both cells on their own eval with nothing else changed.